Users of a marathon coaching app chat about work, movies and weekend plans between questions about their runs. The developer wants the notes carried from one conversation to the next to cover training only.

The app uses the memory tool on the Claude API, which lets Claude write files under `/memories` and read them back in later conversations. What gets written there can be guided through the prompt. A simple pattern is "Only write down information relevant to <topic> in your memory system.", with the topic filled in for the product:

```text
Only write down information relevant to marathon training in your memory system.
```

The guidance lives in the prompt, and the tool definition stays the same. The `tools` entry `{"type": "memory_20250818", "name": "memory"}` is the tool's entire configuration.